A university's research computing developer wants every claude.ai project ID on her list labeled with a department code. One ID belongs to a project that no staff member set up: claude.ai created it for a feature of its own. Her script gets a `404` error whenever it reaches that entry.

This is the expected response. The script uses the Admin API for project tags, in beta for eligible Claude Enterprise organizations, where a tag pairs a key such as `cost_code` with a value such as `CC-2075` so that reports can total usage and cost. The project tag endpoints work with classic projects and with projects in the new projects experience, but requests for projects that claude.ai creates for one of its own features return `404`.

She should take that ID out of the labeling run and avoid counting its failure as a bug in the script.